**Q: Our policy-monitor sweep from the privacy-legal plugin came back with findings. How urgent are they, and what if the feature already shipped?**

The Next steps checklist in the sweep report of the policy-monitor skill (anthropics/claude-for-legal) sets the urgency by classification. Each REQUIRED update, meaning the privacy policy contradicts or doesn't cover the processing, needs a decision before the associated feature or processing goes live. If it is already live, the decision is needed immediately. ADVISABLE updates, where the policy is silent but not in conflict, are lower urgency but worth addressing at the next policy refresh. The checklist's last item gives the date of the next scheduled sweep. The skill drafts language and flags decisions; a human reviews and approves every change.